**Briefing: Claude Science and its product guide**

Claude Science is an Anthropic application aimed at life science research. Anthropic's Claude Science product guide lists it as in beta and describes its scope as "every digital step of life science."

Anthropic frames the problem that the application addresses as a "toil tax," the company's phrase for a burden of toil that it says falls on every experiment. Claude Science is presented as Anthropic's answer to that tax.

The guide states two design aims for the beta application. The first concerns location: Claude Science is built to run next to the scientist's data. The second concerns the quality of the output: it is built to produce results that can be "traced, reproduced, and defended." Both aims are Anthropic's own description of the product.

The product guide itself, published on claude.com and marked as a 38-minute read, moves from a broad question to a narrower one. It opens by covering which Claude surface to reach for and when, where a surface is one of the forms in which Claude is offered. It then treats in depth how to deploy Claude Science inside a research organization. That deployment material comes with customer examples, a rollout roadmap, and answers to the questions that chief information officers (CIOs) and IT leaders ask.